**The added sentence in the clear confirmation**

"Clearing also deletes any comment that couldn't be loaded." is the sentence that the Security posture page in claude.ai adds to its clear confirmation when a comment could not be loaded. It is left out in one case: an attestation valued Accepted risk or Failed on an automatic control, with a note that it is not in effect because the control's check passes. There, regardless of the refusal message, the confirmation says that any saved comment will be deleted and that clearing cannot be undone. For an accepted risk, it says "reason."